**Hi! I'm pretty new to this. I'd like a small script that invites teammates to our Anthropic organization and shows which invites exist. Can the TypeScript SDK do that?**

Yes. The Anthropic TypeScript SDK groups organization invites under `client.organization.invites`, with `client` being your SDK client. One method creates an invite and another lists them:

```ts
// POST /v1/organizations/invites -> OrganizationInvite
client.organization.invites.create({ ...params });

// GET /v1/organizations/invites -> OrganizationInvitesPage
client.organization.invites.list({ ...params });
```

Calling `create` sends a POST to /v1/organizations/invites and returns an `OrganizationInvite`, the object for that one invite. Calling `list` sends a GET to the same path and returns an `OrganizationInvitesPage`. Neither call takes an ID argument; each takes a single params object, shown here as `{ ...params }`.